Tomasz is drafting a proposal to swap an awkward Model Context Protocol (MCP) feature for a cleaner design. A colleague tells him that he must ship the new design in one specification revision, wait, and retire the old one only in a later revision so the replacement can prove itself.

SEP-2596, the Specification Feature Lifecycle and Deprecation Policy created 2026-04-17, does not require a separate prior revision for that purpose. A deprecation takes effect only when its revision is released, and the twelve-month minimum window starts then. A replacement introduced in that same revision is therefore proven over the window itself.

Tomasz can have the replacement and the deprecation arrive in one revision. Before any removal, Core Maintainers must still confirm that the migration target he named is Active. SEP-2596 is a historical record, and the current specification is authoritative.